Yusuf supports a research team whose assistant app shows a prompt picker for every connected server. For some servers the picker opens empty, and people file tickets about it. He wants the app to learn up front what kinds of features each server offers.

That information is in the `capabilities` field of the `DiscoverResult`, which is what a server sends back for `server/discover` in the Model Context Protocol (MCP) specification version 2026-07-28. The field describes what the server supports, including tools, resources, and prompts, among other things. An example value:

```json
{
  "capabilities": {
    "tools": {},
    "resources": {}
  }
}
```

This server declares tools and resources, and prompts do not appear. Yusuf asks the app's developers to read `capabilities` from the single discovery response and show the prompt picker only for servers that list prompts.